The text inside a thinking block on the Claude API is not Claude's verbatim thinking. A different model reads the full thinking and writes a summary that retains the key ideas. Changing `display` does not alter this, because none of its values returns the raw thinking. For the rare case in which raw thinking is needed, the route is Anthropic sales at sales@anthropic.com.